**Trying again after a failed key add on claude.ai**

*Adding our customer-managed encryption key (CMEK) on claude.ai failed, and I think I've now fixed the problem on our side. Do I have to start from scratch and retype everything?*

No retyping is needed. Click **Add key** again, and the dialog box opens with the details you entered earlier. From there, select the checkbox, click **Continue**, and then click **Add**. The failure message "The encryption key couldn't be added." means the check on your key failed, and clicking **Add** runs that check again. For that reason, make sure the cause in AWS KMS, Google Cloud KMS, or Azure Key Vault is resolved before you retry.